**My drift check compares Claude's federation rule list against our config. Will archived rules show up as noise, and how would I see them when I do want them?**

They stay out of the results unless you ask. List calls for Workload Identity Federation resources in the Admin API, meaning service accounts, federation issuers and federation rules, omit archived items by default. A plain list therefore gives your drift check only the resources that haven't been archived.

To see the archived ones too, pass `include_archived=true` on the list request. That works because archiving is a soft delete rather than a removal. As with every call to these endpoints, authenticate with an `org:admin` OAuth token, not an Admin API key.